Diego writes a TypeScript script that pulls ticket counts from a Model Context Protocol (MCP) server at 3 a.m. The normal flow opens a browser for login, which stalls the job. His administrator has issued an application ID and a secret.

The MCP TypeScript SDK handles this with `ClientCredentialsProvider`, its client secret provider for the OAuth Client Credentials extension, which authenticates an application with no user interaction:

```typescript
import { ClientCredentialsProvider } from "@modelcontextprotocol/client";

const provider = new ClientCredentialsProvider({
  clientId: "my-service",
  clientSecret: "s3cr3t",
  expectedIssuer: "https://auth.example.com",
});
```

`clientId` and `clientSecret` are the issued credentials. `expectedIssuer` pins the one authorization server allowed to receive them. Client secrets are long-lived, and a leaked one lets an attacker silently act as the application until it is rotated. Diego therefore keeps the real value in a secrets manager, rotates it regularly and after any suspected compromise, and limits it to minimum permissions.